**Q: Before we commit: our app streams, runs batches, caches prompts, calls tools and uses thinking. What survives a move to Claude Platform on AWS?**

Everything on that list is supported on Claude Platform on AWS:

- **Streaming:** full SSE support for real-time responses.
- **Batch processing:** available for high-throughput workloads.
- **Prompt caching:** the 5-minute TTL, the 1-hour TTL and automatic caching, covering tools, system prompts and message history.
- **Tool use:** all capabilities, plus the code execution tool, which runs code in Anthropic's managed sandbox.
- **Files API:** upload files and reference them across requests.

Adaptive thinking and the effort parameter keep the parameters that they have on the first-party Claude API. Extended thinking does too, though only on models that support it.